`agent_toolset_20260401` is a Claude Managed Agents toolset listed in an agent's `tools`. Two keys configure it: `default_config` sets the defaults, and `configs` holds settings for individual tools by name. The Python example enables the toolset under the `auto` permission policy, where a call can pause for approval, and turns off both `web_fetch` and `web_search`.

```python
agent = client.beta.agents.create(
    name="Coding Assistant",
    model="claude-opus-5-6",
    tools=[
        {
            "type": "agent_toolset_20260401",
            "default_config": {"enabled": True, "permission_policy": {"type": "auto"}},
            "configs": [
                {"name": "web_fetch", "enabled": False},
                {"name": "web_search", "enabled": False},
            ],
        },
    ],
)
```